`ant profile list` prints the profiles known to the Anthropic CLI so that you can inspect them. Each profile is a saved Claude API login created with `ant auth login`, typically one per workspace. Its companion, `ant profile activate <name>`, changes which of those profiles is the default. A common sequence is to look first and then switch:

```sh
ant profile list
ant profile activate <name>
```